**Q: Someone types "nevermind" after queuing three requests in our Claude Managed Agents (beta) bot. Sending that as a normal message means it waits its turn, right? What's the faster way?**

Right, a `user.message` is processed in order behind the others. Map "nevermind", "stop" and "cancel" to a `user.interrupt` event instead. It jumps the queue ahead of any pending user messages and forces the session into `idle`.

One state behaves differently. When the session is paused at its budget (`stop_reason: budget_reached`), the interrupt is accepted and ignored: it is never persisted and changes nothing. A successful send at that point doesn't mean that anything happened, and the event won't be in the session's history.